"Compare last season's irrigation logs" is all a farm-software developer sent to her agent, which runs on Claude Fable 5 and also handles soil readings and pump maintenance. The comparison came back accurate but aimed at the wrong question, because the agent had to guess the purpose.

Claude Fable 5 tends to do better when the prompt states why something is being asked. Context lets it link the task to relevant information instead of inferring intent, which matters especially for long-running agents that draw on several workstreams. The template is:

```text
I'm working on [the larger task] for [who it's for]. They need [what the output enables]. With that in mind: [request].
```

Filled in, it might read: "I'm working on next year's watering plan for an orchard manager. They need to decide which pumps to replace. With that in mind: compare last season's irrigation logs."